The `tool_execution_failed` diagnostic log record from Claude for M365 is not sent for every failed tool call. The add-ins for Excel, PowerPoint, Word, and Outlook omit it when a call fails in a way they expect, such as a change the user declined or a tool that a policy blocked, though some policy refusals send a record of their own. A PowerPoint slide worker's failed tool call does not produce it either. The diagnostic records on your custom OpenTelemetry collector are therefore not a count of failures.